**Migration checklist: moving an admin script to Claude Platform on AWS**

A script written against the Claude Admin API may call routes that Claude Platform on AWS does not serve. Work through these checks before pointing it at the platform.

1. **Inventory the routes.** Write down the method and path of each request. Claude Platform on AWS maps every route it offers to an IAM action in the `aws-external-anthropic` namespace, and its gateway denies public API routes that have no entry in that mapping.

2. **Sort the Admin API calls.** Exactly four groups are offered: workspace routes, external key routes, telemetry destination routes, and the Usage and Cost Analytics API. Any other Admin API call has to be removed from the script.

3. **Grant the reporting actions.** A spend report uses two routes, and each has its own action:

   | Route | Action | CloudTrail type |
   | --- | --- | --- |
   | `GET /v1/organizations/analytics/usage` | `ListAccountUsage` | Data |
   | `GET /v1/organizations/analytics/cost` | `ListAccountCost` | Data |

   A custom policy listing only `ListAccountUsage` does not allow the cost request.

4. **Decide what needs no script at all.** Creating, updating and archiving a workspace can be done by hand in the AWS Console. The Claude Console offers the same three operations to someone holding the Admin role. Registering an encryption key and attaching it are also possible in the Claude Console.

5. **Diagnose denials in the right order.** When a request is refused, first confirm that the route is in the mapping. If it is listed, check the policy for the matching action. If it is absent, widening the policy is not the remedy, since the route is unavailable on this platform.